Connecting Claude to an MCP server that is private can be done through an Anthropic MCP tunnel. The Claude marketplace lists a plugin built for this purpose, which takes the tunnel's Docker Compose quickstart from beginning to end. That plugin is named MCP Tunnels, and its page is found at claude.com/marketplace/plugins/mcp-tunnels.